AskUserQuestion questions, which Claude Code slash commands use to gather input from the user, should each carry 2-4 options, as recommended by the interactive-commands reference of the command-development skill in the plugin-dev plugin. The same guidance says to group related options and to avoid overwhelming the user with too many choices. An "Other" option, which lets the user give custom input, is provided automatically.